"What exactly do I upload, and where?" asks the web developer at a dog-walking marketplace. The backend team has a private key for signing its agents' tokens and wants the matching public keys online so that the scheduling gateway can check them.

For agent identity in self-hosted Claude Managed Agents, the server binary generates those files. The backend team runs `export-issuer` with two environment variables, the issuer URL (where receivers fetch the keys) and the path of the signing key:

```bash
CMA_AGENT_IDENTITY__ISSUER=https://agents.example.com \
CMA_AGENT_IDENTITY__KEY_FILE=./agent-identity/signing-key.pem \
  ./cma-server export-issuer -out issuer-files
```

The public keys land in `issuer-files/.well-known/`. The web developer serves the `issuer-files` directory at the root of the issuer's hostname, here `agents.example.com`, with the content type `application/json`.

Repeating key creation and publishing can overwrite the key and publish a different one, after which receivers refuse the servers' tokens.